**Q: My MCP server returns `403 insufficient_scope` on some calls. While debugging I'd like to see the raw error in the Inspector. Is that configurable?**

Yes. The MCP Inspector web client has an **Insufficient-scope response** option in each server's OAuth Settings, which you reach through Server Settings on the server's row.

It decides which of two things happens when a `403 insufficient_scope` response arrives: the Inspector either triggers step-up authorization or surfaces the error to you. Choose to surface the error when you want to look at the failure itself, and choose step-up when that flow is what you are testing. The choice is made per server.